**Questions and Answers: Claude in Selling and Bookkeeping**

**What results has Anthropic reported for shopping agents built on Claude?**
According to Anthropic, retailers running shopping agents on Claude saw carts up to 35% larger and shoppers 60% more likely to complete a purchase. The figures accompany a piece titled "Building commerce agents with Claude."

**Does 35% describe a typical retailer?**
Anthropic states the cart figure as "up to 35% larger," which marks the top of what retailers saw. The 60% figure measures something else, namely how much more likely shoppers were to finish buying.

**How does J.Crew use Claude?**
J.Crew's Style Advisor uses Claude to make online shopping more personalized. The distinguishing feature is the unit that it offers, which is a complete look instead of an individual product.

**Are the 35% and 60% figures J.Crew's results?**
Anthropic attributes them to retailers running shopping agents on Claude as a group. The J.Crew story is a separate item, and the figures are not presented as that company's numbers.

**What exists for the accounting side of a business?**
Intuit has two plugins for Claude, one for QuickBooks and one for Accountant Suite. With them, businesses and accountants can manage their books in Claude.

**Can a user of the Intuit plugins check an edit first?**
Yes. The QuickBooks and Accountant Suite plugins let users review changes before they are saved. Anthropic's announcement of them is titled "Bringing QuickBooks Financial Platform into Claude."